Halfway through logging a traveling salesperson out of Claude, an on-call administrator gets a `503` response. He can't tell whether some logins were closed, and he worries that a second attempt might undo the first.

With the Claude API's Sign Out User endpoint, `POST /v1/organizations/users/{user_id}/sign_out`, the answer to a `503` is to send the request again to finish the sign-out. Anything already ended stays ended, so sessions, trusted devices and OAuth tokens closed by the first attempt do not come back. He repeats the call with the same `user_id` and the same required header, `anthropic-beta: admin-user-sign-out-2026-10-08`.

A `503` differs from a refusal, which arrives as a `400` or `403` error that says why. The endpoint is in beta for Claude Enterprise organizations, where an API key needs the `write:members` scope.